A data analyst at a city planning office has been splitting long reports into single pages by hand, because she assumed that many pages, pictures, and tricky layouts would be too much to send at once. She uses Claude on Amazon Bedrock from Python.

Given a PDF, Claude on Amazon Bedrock analyzes the entire content. It can process multi-page documents with complex layouts, images, and structured information. In a Claude Academy example, Claude summarized a PDF of the Earth Wikipedia article, a multi-page document of this kind. The analyst can send her report as one file in a `document` object, the message block that carries a PDF:

```python
with open("./report.pdf", "rb") as f:
    file_bytes = f.read()

content = [
    {"document": {"format": "pdf", "name": "report", "source": {"bytes": file_bytes}}},
    {"text": "Summarize the main findings of this report"},
]
```